After Claude issued a refund that a manager would have questioned, a concert merchandise store decides that a person must say yes before any refund goes out. Its Go support bot already lets the Anthropic Go SDK's beta tool runner handle the tool use loop, and the team fears a rewrite.

Needing a person's approval before a tool call is one of the reasons to write a manual loop, where the application checks `StopReason`, executes tools itself and feeds `tool_result` blocks back. Code that is already on the tool runner has another option, which is to gate the approval in the tool's handler. The handler is the function passed to `toolrunner.NewBetaToolFromJSONSchema`. For the store, the refund handler asks the manager first and performs the refund only on approval, while the rest of the runner setup is left in place.